**The `Elicitation` hook**

The `Elicitation` hook in Claude Code responds automatically to MCP elicitation requests. Elicitation is how a Model Context Protocol server asks for structured input in the middle of a task, and Claude Code ordinarily handles it by displaying an interactive dialog in the terminal. When the hook auto-responds to a request, no dialog is shown for it.